**Q: Someone told me the Zoom Video SDK can't be run on the server side in Next.js. True?**

True. The framework reference in the Zoom plugin, a partner-built Claude plugin in Anthropic's knowledge-work-plugins repository, marks this point as critical: "The Video SDK uses WebAssembly and must run client-side only." Importing `@zoom/videosdk` at the top level causes server-side rendering (SSR) issues in Next.js. The reference gives two correct approaches, the `'use client'` directive or a dynamic import with SSR turned off:

```tsx
// ❌ WRONG: Importing at top level causes SSR issues
import ZoomVideo from '@zoom/videosdk';

// ✅ CORRECT: Dynamic import or use 'use client' directive
'use client';

// Or use dynamic import
const ZoomVideo = dynamic(() => import('@zoom/videosdk'), { ssr: false });
```